`server-side-fallback-2026-07-01` is a beta feature ID: it identifies refusal fallbacks, which let the Claude API retry a request declined on Claude Fable 5.2 (`claude-fable-5-2`) with a fallback model. IDs of this kind are sent in `anthropic-beta`, a header that requests using beta features must include.

```bash
-H "anthropic-beta: server-side-fallback-2026-07-01"
```

The exact ID matters. An array such as `"fallbacks": [{"model": "claude-opus-4-8"}]` accepts `server-side-fallback-2026-06-01` or `server-side-fallback-2026-07-01`, while the scalar `fallbacks: "default"` needs the latter. Any other `server-side-fallback-*` value returns a 400. Fallbacks are unavailable on Amazon Bedrock, Vertex AI and Microsoft Foundry, not listed for Claude Platform on AWS, and rejected by the Batches API.